`ANTHROPIC_API_KEY` is the environment variable from which the Claude Agent SDK Excel Demo takes its Anthropic API key. Setting it is one of two ways to configure the key for this Electron spreadsheet app; the other is to let the application prompt for the key the first time it runs. Keys are obtained at console.anthropic.com. The Excel Demo itself is an Anthropic sample intended for local development only.